A freelance developer has a working bridge between a client's chat app and their hosted agents. The client now asks for one more capability, and he needs to know which files to edit and in what order.

In the Managed Agents MCP server (TypeScript) quickstart from anthropics/claude-quickstarts, adding a tool takes two steps. First, he writes the SDK call in `src/managed-agents.ts`. Second, he registers the tool in `src/tools.ts` with a zod schema and a scope. The scope is one of three values:

```
"agent"
"session"
"listing"
```

The scope matters because it runs the `ALLOWED_AGENT_IDS` check, and registration throws if it doesn't match the schema. Before starting, he should look at the table in `skill.md`, which lists what is deliberately not exposed: destructive operations and secrets.